**Q: Claude Code `/diff` pane: how do I scroll and move around?**

The header, the file list and its toggles stay fixed, and the mouse wheel moves the hunks under them three rows a tick. If the wheel is over a file list longer than its eight rows, it moves the list instead, one file a tick. Clicking a file's row puts that file's hunks at the top.

From the keyboard, `ctrl+up`/`ctrl+down` and `opt+up`/`opt+down` scroll the file list. The chord `ctrl+x b` moves the comparison base on, meaning that it changes what the working tree is compared against. These keys match those of Claude Code's built-in diff panel.